**Q: How does Anthropic know whether Claude is making things up less often? Is there any actual measurement?**

Yes. Anthropic regularly tests Claude with thousands of questions designed specifically to trip it up. They cover obscure facts, niche topics, and questions where the truthful answer is "I don't know."

The measurements include:

- how often Claude correctly says it is unsure
- whether it makes up citations or statistics
- how often it hedges appropriately versus stating something false with confidence

These tests target hallucinations, meaning errors in which an AI model invents information. Anthropic uses the results to catch problems and to track its progress.